Getting a no-thinking response from Claude Opus 5 takes an explicit setting, because this model thinks by default in the Claude API. On Opus 4.7 and Opus 4.8, saying nothing about thinking was enough to skip it; on Claude Opus 5 the same request runs adaptive thinking, equivalent to `{"type": "adaptive"}`. Turning it off works at effort `high` or below and fails with a 400 at `xhigh` or `max`. The setting is the disabled type of the `thinking` parameter, shown here in Python SDK form:

```python
thinking={"type": "disabled"},
output_config={"effort": "medium"},  # xhigh or max here returns a 400
```